**Where does Claude's safety data physically end up? Does it depend on how the organization is set up?**

It does, and there are three arrangements. The data in question is Sealed Safety Data: prompts, responses, and model reasoning, encrypted in Anthropic's format.

- **Anthropic managed** is the default. Sealed Safety Data sits in Anthropic-managed storage.
- **Enterprise Frontier Safeguards (EFS)** is a beta Zero Data Retention (ZDR) option for eligible organizations. Sealed Safety Data is written to your bucket, in your own cloud account.
- **Legacy ZDR** does not retain Sealed Safety Data at all.

EFS and Legacy ZDR both carry the ZDR name, but they differ on this point: EFS places the data in storage you own, while Legacy ZDR keeps none.